`PR Steward hasn't started: billing for PR Steward isn't set up` is a comment that Claude Code's PR Steward can post on a GitHub pull request. Resolving it takes an Owner or a Claude Ship admin of the Claude organization. That person chooses a repository where PR Steward is on and switches its **Steward** setting to another option, as long as the new option isn't **Off**. The original value can be restored immediately.